**Q: The workflow run in my session is only paused, so nothing is executing. Surely that can't block a change to the MCP servers?**

It does block it. In Claude Managed Agents (beta), a paused workflow run counts as open, just as a running one does. While any run is open, updating the session's agent configuration returns a 400 error, even if the session's status is `idle`.

Sending `user.interrupt` won't clear the block, since an interrupt leaves the run open and the update fails again afterward. You have two ways forward. Send a `user.message` that asks the agent to stop its runs, or wait until every run has ended. After that, with the session `idle`, the `mcp_servers` update can be made.